# Worked example: a test gate on task completion in Claude Code

A project runs its suite with `npm test`, and no task should close while that command fails. Claude Code's `TaskCompleted` hook event is built for this kind of rule. It runs at the moment a task is being marked as completed, so criteria such as tests or lint checks can be enforced first.

The handler is a command hook, a shell script that receives the event JSON on stdin:

```bash
#!/bin/bash
INPUT=$(cat)
TASK_SUBJECT=$(echo "$INPUT" | jq -r '.task_subject')

# Run the test suite
if ! npm test 2>&1; then
  echo "Tests not passing. Fix failing tests before completing: $TASK_SUBJECT" >&2
  exit 2
fi

exit 0
```

**Run one: a test is failing.** An agent calls the `TaskUpdate` tool to mark "Implement user authentication" as completed. The script extracts that title from `task_subject`, `npm test` fails, and the script writes this line to stderr:

```text
Tests not passing. Fix failing tests before completing: Implement user authentication
```

Exit code 2 keeps the task from being marked as completed, and Claude Code passes the stderr message to the model as feedback.

**Run two: the suite is green.** After the fix, the agent repeats the `TaskUpdate` call. The `if` branch is skipped, the script reaches `exit 0`, and this hook does not block.

**Run three: no `TaskUpdate` call.** The event has a second trigger. When a teammate in an agent team ends its turn holding in-progress tasks, `TaskCompleted` fires as well, so the suite runs in that case too.